**Q: EU AI Act transparency deadline? Going by the claude-for-legal watch list.**

December 2, 2026, according to the Product Legal Currency Watch in the product-legal plugin of Anthropic's claude-for-legal repository, as of May 2026. The file, which tracks areas of product and consumer protection law likely to have changed since model training, says the EU AI Act's transparency obligations are now on a shortened timeline. It attributes the change to the Digital Omnibus, which set the grace period to 3 months. The file's own instruction is that a launch review citing an effective date like this one should flag that the area moves and should be verified.